# Questions and answers: which Claude product does each recipe build on?

Claude Cookbook recipes about agents sit on different foundations, among them the Messages API, the Claude Agent SDK and Claude Managed Agents.

**I have never used Claude Managed Agents. Where do I begin?**
Begin with "Managed Agents tutorial: iterate on a failing test suite" (April 2026), the entry-point tutorial for that API. An agent repairs three planted bugs in a `calc.py` package, and along the way you see agent, environment and session creation, file mounts and the streaming event loop.

**How do I deploy an agent written with the Claude Agent SDK?**
"Hosting your agent" (May 2026) deploys a research agent at three tiers of operational maturity: Docker, Modal and Kubernetes. The container image and the HTTP interface are identical at each tier.

**Is there an Agent SDK example for security research?**
Yes. "The vulnerability detection agent" (April 2026) works on a C target. It builds a threat model, looks for memory-safety bugs using built-in file tools, and sorts its findings into a structured report.

**Can I match Claude's published search benchmark scores with the Messages API?**
That is the goal of "Reproduce Claude's agentic search benchmark scores in the Messages API" (June 2026). Its harness combines programmatic tool calling, server-side compaction and task budgets to reproduce the published DeepSearchQA and BrowseComp scores.

**What if I want only the mechanics of agents working asynchronously?**
Read "Async multi-agent orchestration" (June 2026), which reduces two patterns to bare messaging and lifecycle handling. One is a fixed N-agent team that exchanges peer messages through a shared hub, and the other spawns async subagents dynamically.